**Q: I'm new to the Zoom Meeting SDK on Windows. I have my meeting service object, but how do I get from there to the AI Companion stuff?**

It takes two calls. Starting from `IMeetingService`, call `GetMeetingAICompanionController()` to get the `IMeetingAICompanionController`, then call the getter for the helper you want on that controller. The AI Companion example in the Zoom plugin from Anthropic's knowledge-work-plugins repository checks both pointers for null and returns early if either one is missing:

```cpp
IMeetingAICompanionController* aiCtrl = meetingService->GetMeetingAICompanionController();
if (!aiCtrl) return;

IMeetingAICompanionSmartSummaryHelper* summaryHelper = 
    aiCtrl->GetMeetingAICompanionSmartSummaryHelper();
if (!summaryHelper) return;
```

This code retrieves the Smart Summary helper. The helper for AI Q&A about meeting content follows the same pattern with `GetMeetingAICompanionQueryHelper()`.